Can a second API key delete an Agent Skill that a different key uploaded to the Claude API? It can, provided it has access to the same workspace, and it can read and use that Skill as well. No narrower boundary exists per end user, per conversation or per session. The reason is that custom Skills, meaning the ones you upload rather than Anthropic's pre-built ones, are accessible to the whole workspace.